**Wait 5 minutes, then start the tests over**

Five minutes is the pause to leave between correcting a problem and testing again when an agent's grant-based MCP access fails a check in self-hosted Claude Managed Agents. After the pause, begin from the first test and work through all of them in sequence, starting fresh sessions instead of reusing earlier ones. This rule covers the checks that precede real use of workload authorization grants (beta) and their `wag` credentials.